`/comps`, `/dcf`, and `/earnings` are Skills available in Cowork after the financial services plugins are installed. Their forms are:

```
/comps [company]
/dcf [company]
/earnings [company] [quarter]
```

The first runs a comparable company analysis, the second builds a DCF (discounted cash flow) valuation model, and the third generates a post-earnings update report. Only `/earnings` takes a quarter in addition to the company. AI-generated financial analysis should always be reviewed by a qualified professional before being used in decision-making.